Async tools are a Claude Managed Agents (beta) feature that frees the agent from waiting idle on slow tool calls. While such a call is still running, the agent can continue its work and answer messages. The feature is configured through `async_tools` when the session is created. On the client side, your application answers each tool call as the event for that call arrives.